**When Chat's sandbox commands can connect anywhere**

Unrestricted outbound access from Claude's analysis commands in Chat in Claude Desktop on third-party (3P), version 2.42304.0 or later, means the sandbox's network filtering is off. In that state a command in the advanced file analysis sandbox, which by default asks no approval, could send attached files to any host or execute code fetched from one. An admin who sees this behavior should check `allowedEgressHosts`, because the entry that disables the filtering is `"*"`.